Code that handles memory tool commands in the Claude API should refuse a command when any of four conditions is true:

- The path doesn't start with `/memories`.
- The path contains `..` or a backslash, either of which can lead out of the folder.
- The file's real location is outside the memory folder. A symbolic link inside the folder can point anywhere, so check where the path really ends up.
- The command would delete or rename the memory folder itself, along with every note in it.

The memory tool's documentation lists more safeguards.